# How to change the effort level in Claude Code

Effort sets how much Claude reasons before it responds. Claude Code lets you change it from several places.

**With `/effort`.** The bare command opens an interactive slider, a level name sets that level directly, and `auto` clears the level saved for the active model.

```
/effort
/effort high
/effort auto
```

**In `/model`.** While selecting a model, press the left and right arrow keys to move the effort slider. The new level starts no later than your next message. Claude can continue at the old level until then, even on a newly chosen model.

**For one session.** Launch with `claude --effort high`, or pick a level from the effort control on a phone or browser in a Remote Control session (v2.1.234 or later). `Shift+Up` and `Shift+Down` in the prompt input step one level up or down. With a Claude subscription or Anthropic API key, those keys need v2.1.311 or later in a session that fetches feature flags. Cloud providers have stricter requirements, and a Claude apps gateway does not offer the keys.

**With an environment variable.**

```bash
export CLAUDE_CODE_EFFORT_LEVEL=high
```

This variable outranks a level picked in the session, so Claude works at its level whatever the `/model` slider shows. The values `auto` and `unset` make Claude Code send no effort level.

**In settings.** `modelSettings` stores a level per model. `effortLevel` takes `low`, `medium`, `high` or `xhigh` as the default for models that have none, although in user settings it is ignored for Opus 5.5, Sonnet 5.5, Haiku 5.5, Fable 5.2 and newer models. Both keys reject `max`. Ultracode, a Claude Code setting that orchestrates dynamic workflows, uses a separate `ultracode` key.